The leader of a prospecting team sees account executives getting a tailored weekly briefing and asks how much rework a version for her people would take. At Anthropic it took one field. When the company's business development representatives (BDRs) wanted their own version of Adam Ward's Claude Code digest, his team duplicated the prompt and changed a single field. The change was needed because BDRs map to accounts through a different relationship in the CRM than account reps do. The prompt structure and content rules carried over unchanged, and the BDRs were live within two days. Ward wrote on August 24, 2026 that he had since done the same for the customer success and alliance teams, and that he also provides an overview of all marketing activities for other cross-functional partners outside sales.